To find out how a GitHub repository was granted in Claude Tag and where it applies, select **GitHub** on the **Claude's connectors** tab under **Claude's access**. The page gives the number of GitHub accounts with the Claude GitHub App installed. Below the **Set by** column heading, a bundle name means that bundle holds the repository, and **Here** means it was picked for a place such as a workspace or channel; **Used at** shows where the grant applies. Both columns belong to the **Access from** table.